The keyword `ultracode`, included in a Claude Code prompt you type, runs that one task as a dynamic workflow, meaning Claude writes a script that orchestrates many subagents instead of working turn by turn. The session's effort level is unchanged.

```text
ultracode: audit every API endpoint under src/routes/ for missing auth checks
```

Saying "use a workflow" or "run a workflow" is treated as the same opt-in. The keyword affects only how Claude structures the work. Tool calls made by the workflow's agents go through the same permission checks and sandboxing as every other tool call in the session.